**Q: I assumed `retrieve` on a plugin version would hand me the plugin's content as bytes. Is that the right call in the Rust SDK?**

No, the content has its own method. In the Anthropic Rust SDK, `retrieve(VersionRetrieveParams)` on the beta accessor `client.beta().organization().plugins().versions()` returns a `BetaPluginVersion`. To download the content of a version, call `download(VersionDownloadParams)` on the same accessor. It sends `GET /v1/organizations/plugins/{plugin_id}/versions/{version}/content`, which is the `retrieve` path with `/content` added, and awaiting it returns a `ByteStream`.

```rust
// params: VersionDownloadParams
// returns ByteStream
client.beta().organization().plugins().versions().download(params).await
```